**Q: We don't run a corporate proxy. What should happen to the proxy lines in Claude Code's HIPAA sample settings?**

Delete them. `settings-hipaa.json`, the sample settings file in the anthropics/claude-code repository's HIPAA example, has four proxy variables that contain this placeholder address:

```
proxy.example.internal:8080
```

An organization without a proxy removes those four lines and also the two `NO_PROXY` lines. An organization that does have a proxy keeps the lines and replaces the placeholder in all four variables with its own proxy. Leaving the lines as shipped doesn't work in either case, because an unedited placeholder stops Claude Code from starting.